`error` mode is the preserved-thinking behavior selected by setting `thinking.block_binding.prefix_mismatch_behavior` to `"error"` in a Claude API request (beta header `thinking-binding-controls-2026-08-01`). On models that run the check, such as Claude Fable 5.2, a thinking block whose preceding system prompt, tools or messages changed causes a 400. The rejection comes before any output is produced. Sending the same request body again fails in the same way.